A zero on an eval case can mean that the model refused, that the eval harness or serving layer hit an error, that the attempt timed out, or that the model truly failed the task. Rolled into a single rate, these causes become indistinguishable. When a Claude-powered app's zeros come from such a mix, the final report of an eval hill-climb (`/claude-api hillclimb`) gives a separate count for each cause. That set of counts is called the failure taxonomy.